"Agents that remember" is a workshop at Code with Claude that runs for 45 minutes. Participants work through two steps in order. First they wire persistent memory onto a Claude agent, meaning memory that lasts after a session is closed. They then use Dreaming to batch-consolidate the agent's past transcripts into structured recall.